# pypdf and qpdf compared: merging, splitting and rotating

The `pdf` skill in the research-agent demo of anthropics/claude-agent-sdk-demos shows two routes for rearranging pages: the Python library pypdf and the command-line tool qpdf.

**Merging.** With pypdf, a single `PdfWriter()` collects every page from each `PdfReader`, and the result is saved to a file opened in `"wb"` mode. qpdf does it in one command.

```python
from pypdf import PdfWriter, PdfReader

writer = PdfWriter()
for pdf_file in ["doc1.pdf", "doc2.pdf", "doc3.pdf"]:
    reader = PdfReader(pdf_file)
    for page in reader.pages:
        writer.add_page(page)

with open("merged.pdf", "wb") as output:
    writer.write(output)
```

```bash
qpdf --empty --pages file1.pdf file2.pdf -- merged.pdf
```

**Splitting.** Here the two examples produce different results. The pypdf version loops over `enumerate(reader.pages)`, makes a fresh `PdfWriter()` for each page, and writes one file per page, named like `page_{i+1}.pdf`. The qpdf version pulls out a range of pages:

```bash
qpdf input.pdf --pages . 1-5 -- pages1-5.pdf
```

**Rotating.** In pypdf, `page.rotate(90)` turns a page 90 degrees clockwise, and the page is then added to a `PdfWriter`. The qpdf counterpart names both the angle and the page number, here 90 degrees on page 1:

```bash
qpdf input.pdf output.pdf --rotate=+90:1
```

**Jobs shown with one tool only.** The skill reads document metadata through pypdf, where `reader.metadata` exposes `title`, `author`, `subject` and `creator`. It removes a password through qpdf, and the command requires the password to be supplied:

```bash
qpdf --password=mypassword --decrypt encrypted.pdf decrypted.pdf
```